Halving the token bill for Claude Opus 5.5 is possible by changing how requests are submitted. Take a job with 10 million input tokens and 2 million output tokens. At the base rates of $4 and $20 per million tokens, it costs $40 plus $40, or $80. With 50% off input and output alike, the total is $40. That discount comes from the Batch API.